Zero Data Retention for Claude Code ends when an organization applies the unified HIPAA configuration, and this can't be undone. The unified HIPAA configuration is a Claude Enterprise organization setting for customers that handle protected health information and have a Business Associate Agreement with Anthropic. The Primary Owner, the only role that can apply it, should know beforehand whether the organization has Zero Data Retention for Claude Code, since applying the configuration removes it.